**Authentication failure or permission denial in a Zoom integration**

When Zoom denies permission because scopes are missing, the user lacks permission or shared access has not been granted, the fix is to add the required scopes and check the user's role, and the status seen is `403 Forbidden`. When authentication itself fails because the token is invalid or expired or the `Authorization` header is absent, the fix is to refresh the access token and inspect its format, and the status is `401 Unauthorized`. The Zoom plugin's `common-errors.md`, in Anthropic's knowledge-work-plugins repository, draws this distinction for the Zoom REST API.